For regulated industries, strict data residency requirements, and workloads isolated in a virtual private cloud (VPC), it matters who processes the data. Anthropic points to a path on which Amazon Web Services (AWS) serves Claude itself and therefore remains the sole data processor. The name of that path is Claude on Amazon Bedrock, and Anthropic describes building on it in the on-demand webinar "Enterprise Transformation with Claude on AWS: Paths to Production".